**Our company gets Claude through Microsoft Foundry, and I write Rust. Is there a client for that, and what do I turn on?**

There is one. The Anthropic Rust SDK has a client for each cloud platform that it supports, and the Microsoft Foundry client comes from the Cargo feature named `foundry`. Enable the feature first:

```bash
cargo add anthropic --features foundry
```

Then import the platform's module from `anthropic::platforms`. For Microsoft Foundry the module has the same name as the feature:

```rust
use anthropic::platforms::foundry;
```

The other platform features (`bedrock`, `aws`, `vertex` and `google-cloud`) add clients for AWS and Google Cloud offerings, so they are not the ones for Foundry. The Rust SDK is in beta, and minor releases before version 1.0 can include breaking changes.